# Lab exercise: a traced call to an undocumented endpoint in PHP

**Objective.** Use the Anthropic PHP SDK to call a path that has no documented method, with a trace header attached.

**Step 1.** Define a middleware, which is code the client runs around each HTTP request, and register it. `$next` forwards the modified request.

```php
use Anthropic\Middleware;
use Psr\Http\Message\RequestInterface;
use Psr\Http\Message\ResponseInterface;

final class TracingMiddleware implements Middleware
{
    public function handle(RequestInterface $request, \Closure $next): ResponseInterface
    {
        return $next($request->withHeader('x-trace-id', bin2hex(random_bytes(8))));
    }
}

$client = new Client(requestOptions: ['middleware' => [new TracingMiddleware()]]);
```

**Step 2.** Send the call with `$client->request(...)`. The path below is a placeholder.

```php
$response = $client->request(
    method: 'post',
    path: '/undocumented/endpoint',
    query: ['dog' => 'woof'],
    headers: ['useful-header' => 'interesting-value'],
    body: ['hello' => 'world']
);
```

`method` and `path` are strings here, while `query`, `headers` and `body` are arrays. The call keeps the client's authentication, retries and other features.

**Step 3.** Optionally register an OpenTelemetry tracer provider in the application. With a provider registered, the SDK emits a span for each request that it sends.

**Discussion question.** What if only a parameter is undocumented and the endpoint is a familiar one?

**Answer.** Keep the usual method, for example `$client->messages->create(...)`, and pass `requestOptions: RequestOptions::with(...)` with `extraQueryParams`, `extraBodyParams` or `extraHeaders`. These work on any endpoint and take associative arrays keyed as the API spells its names, such as `max_tokens`. Undocumented properties in the response can be read too.